**Two External Keys response objects in the Claude API, compared**

Among the beta External Keys endpoints of the Claude API, which manage an organization's external key configs, deletion and validation each return a dedicated object. The two objects carry different information.

| | `ExternalKeyDeleteResponse` | `ExternalKeyValidateResponse` |
|---|---|---|
| Reports on | A deleted External Key | A validation roundtrip against the customer's KMS (key management service) |
| `type` | `"external_key_deleted"` | `"external_key_validation"` |
| Other fields | `external_key_id`, `id` | `status`, `error` |
| Nullable field | None | `error` |
| Deprecated field | `id` | None |

The delete object comes back from `DELETE /v1/organizations/external_keys/{external_key_id}`, the call that deletes a config. It states which key was removed through `external_key_id`, a string. A second string, `id`, always repeats the same value, but it is deprecated, and `external_key_id` is the field to use in its place.

The validate object describes an outcome with two possible values. When the encrypt/decrypt roundtrip went through, `status` reads `"success"`. When it failed, or when it timed out, `status` reads `"failure"`, so that single value covers both situations. The `error` field is typed as string or null and depends on `status`: it holds an error message for a `failure` and is null otherwise.

A client parsing the delete object therefore picks up an identifier, while a client parsing the validate object branches on `status` and consults `error` for a failure.